**Q: We run Claude Fable 5.2 on both Google Cloud and Microsoft Foundry. Is fast mode switched on the same way in each?**

No, the two differ. On Claude Models on Google Cloud, you send `speed: "fast"`, the same setting used on the Claude API. That holds for the Anthropic managed offering and the Google managed one, and on the Google managed one Google Cloud sets the prices.

Claude in Microsoft Foundry supports fast mode for Claude Fable 5.2 on deployments hosted on Anthropic, and there it has a dedicated model ID. Direct your requests to a `claude-fable-5-2-fast` deployment and omit the `speed` field.